**The Agent SDK budget cap and subagents**

The budget cap of the Claude Agent SDK, `max_budget_usd` in Python and `maxBudgetUsd` in TypeScript, covers subagents: what they spend counts toward the total. Two things follow once spend reaches the cap. An attempt to spawn another subagent fails with `Budget limit reached`, and Claude Code stops any background subagents that are still running. These cap-enforcement behaviors require Claude Code v2.1.217 or later.